When a reconciliation turns up a duplicate charge, the business owner is the one who voids it in the ledger; Claude is instructed only to flag it and never to void or alter a transaction itself. A related rule bars reconciling any month that has already been filed, so checking that the books remain open comes before any data is fetched. Both rules are approval gates in month-end-prep, a skill in Anthropic's Small Business plugin.